**Requests that leave Claude Code without auto mode's checks**

Sometimes the problem in a gateway test is that Claude Code never sends auto mode's server-side checks in the first place. Two environment settings are the ones to clear for the tested session. `CLAUDE_CODE_AUTO_MODE_SERVER=0` should come out of both the shell and any settings files. `CLAUDE_CODE_DISABLE_EXPERIMENTAL_BETAS=1` should come out as well, but only when the LLM gateway accepts beta features. The sign of this situation is in `/status`, where **Auto mode server** already shows `Disabled` before the first prompt.